**How Claude Code asks a mod what to show**

Just before Claude Code draws the spinner, the band above the prompt, or a pane, it gives mods the chance to supply the content. It does so by firing an event, and a mod's hook on that event returns what should appear. The event is named `ui.render`, and the places it covers are called render sites. A mod, which is a Claude Code plugin with hook code, therefore draws by answering this event whenever one of those sites is about to be drawn.